**Stop pasting the same project briefing into every session**

Rosa maintains a logistics dashboard and opens each Claude Code session with the same chores: explaining the current work, naming the session, and checking that her team's skills have loaded. She wants these done for her at launch.

A SessionStart hook handles this. Hooks are user-defined handlers that Claude Code runs at set points in its lifecycle, and SessionStart runs when a session starts or resumes. The hook prints JSON with a `hookSpecificOutput` object, and each field inside it does one job:

- `additionalContext` adds context for Claude.
- `initialUserMessage` supplies the first user message.
- `sessionTitle` sets the session title.
- `watchPaths` names files to watch.
- `reloadSkills` reloads skills.

These five come in addition to the JSON output fields that every hook can return. Rosa's script returns only the ones she needs, next to `"hookEventName": "SessionStart"`.